An API key created in each Claude Console workspace is how a platform routes traffic when it offers zero data retention (ZDR) on Covered Models under Legacy ZDR. A platform that uses a key scoped to its organization sends a workspace ID header on each request instead. In either case, the platform's own product chooses the workspace for every Covered Model request, and the choice depends on whether the customer behind that request is eligible for ZDR.